A developer who needs to interpret the charts in a financial report, extract the important details of a legal document, get help translating a file, or convert a document's contents into structured output can send the PDF itself to Claude. Claude answers questions about anything in the file, whether it appears as text, a picture, a chart, or a table. On Claude Platform, this capability is called PDF support.